**Parent-organization activity types**

Anthropic's Compliance API feed (`GET /v1/compliance/activities`) includes these `activity_types[]` values for parent organizations:

- `parent_organization_child_attached`: an organization was attached to a parent organization.
- `parent_organization_child_detached`: an organization was detached from its parent organization.
- `parent_organization_member_updated`: a parent-organization admin role was granted or changed for a user.
- `parent_organization_member_removed`: a parent-organization admin role was removed from a user.
- `parent_organization_settings_updated`: parent organization settings were updated.